**Why is my CLAUDE.md being ignored by the Python Agent SDK?**

Q: So I wrote a nice CLAUDE.md with all our project instructions, and my agent acts like it has never seen it. My options have `setting_sources=["user"]`. What did I miss?

A: Your list is missing `"project"`. The Python Agent SDK (`claude-agent-sdk`) loads CLAUDE.md project instructions when `"project"` is included in `setting_sources`, the `ClaudeAgentOptions` option that picks which filesystem setting sources to read. Add it next to the value you already have:

```python
from claude_agent_sdk import ClaudeAgentOptions

options = ClaudeAgentOptions(setting_sources=["user", "project"])
```

Be aware that `"project"` is also the source for the shared settings in `.claude/settings.json`, so that file gets loaded once you add the value.